**Questions and answers: what a Skill's name and description do in the Claude API**

Agent Skills are folders of instructions, scripts and resources that a Messages API request lists in its `container` parameter, alongside the code execution tool. Each custom Skill has a `SKILL.md` file whose YAML frontmatter sets `name` and `description`.

*What does the model see first?* With a supported model such as `claude-opus-5-6`, Claude receives the name and description of every listed Skill in the system prompt. This metadata arrives before any full instructions do.

*Does my prompt have to trigger a Skill?* No. On `claude-opus-5-6` and the other supported models, Claude loads and applies a Skill automatically when it is relevant to the request, and it reads the complete instructions only when they are needed.

*Where do the files end up?* They are copied to `/skills/{skill-name}/` inside the code execution container. The folder takes the Skill's name: `pptx` for Anthropic's PowerPoint Skill, or the frontmatter `name` for a custom Skill. The `skill_01...` ID is not used in the path.

*Which names are allowed?* A `name` can be up to 64 characters long and can use lowercase letters, numbers and hyphens only. XML tags are ruled out, and so are the reserved words `anthropic` and `claude`. A name such as `sales-report` qualifies, while `Sales_Report` and `claude-sales` do not.

*What about the description?* It cannot be empty, cannot exceed 1,024 characters, and cannot contain XML tags.

*How many Skills can one request list?* The ceiling is 20. Listed Skills compose with each other for complex workflows, but unused ones should be left out because they affect performance.